Automatic image downscaling applies on the Claude API when an image exceeds the model's long-edge limit or its limit on visual tokens (28×28-pixel patches). Before processing, the image is scaled to the largest size within the tier's limits, aspect ratio preserved, which caps token cost. Setting the image block's `transformations` field replaces downscaling with rejection and an error. Screenshots and zoom images returned to the computer use and browser use toolsets are never downscaled: an oversized `tool_result` image there draws a validation error, so the application has to resize it first.